# Design note: Claude Tag for an engineering team's Slack channels

**Context.** Claude Tag is Claude in Slack, invoked by mentioning `@Claude`. It reaches outside tools through connections, meaning tools an admin has linked for a channel. This note maps three engineering use cases to the connections each depends on.

**Bug channel: Fix bugs.** Claude reproduces the bug, opens a draft pull request (PR) and follows CI until it is green. GitHub is the required connection. Datadog and Sentry are optional for this use case.

**Repository channel: Work with GitHub.** GitHub is the single connection here. Claude answers questions about the repository in the thread where they were asked, watches pull requests on a person's behalf, and converts postponed chores into draft PRs. The audience is engineering plus anyone else with repository questions.

**On-call channel: Watch monitors and alerts.** Built for on-call and SRE teams, this use case has Claude check dashboards on a schedule and investigate alerts before anyone asks. It needs one of Datadog, Sentry or PagerDuty.

**Connection choices.** GitHub satisfies the requirement for both code-related use cases. Datadog or Sentry plays two parts across the design: either one meets the monitoring requirement in the on-call channel and is an optional addition for bug fixing. PagerDuty qualifies for monitoring but is not among the optional tools for Fix bugs.

**How the work starts.** A mention is one trigger. Every Claude Tag use case can also be set up to run on a schedule or to watch a channel rather than wait for a request, and routines turn any use case into a scheduled job. The dashboard checks in the on-call channel are a natural fit for a routine.